# How to build a session browser with the Claude Agent SDK for TypeScript

A session browser lets a user find an old conversation, read it, label it and branch from it. The Claude Agent SDK for TypeScript gained a function for each of those steps during its 0.2 series.

1. **List the sessions.** Call `listSessions()`, which version 0.2.53 added for discovering past sessions. It returns light metadata, which suits a sidebar. For a paged list, use its `offset` option, which arrived in 0.2.75.
2. **Look up one session.** When the ID is already known, use `getSessionInfo()`, the single-session metadata lookup added in 0.2.75.
3. **Show the conversation.** `getSessionMessages()`, added in 0.2.59, reads the history from the session's transcript file and paginates with `limit` and `offset`. Version 0.2.69 improved its memory usage for large sessions with compacted history.
4. **Label it.** Version 0.2.74 added `renameSession()` for renaming session files, and 0.2.75 added `tagSession()` for tagging them. The 0.2.75 release also put `tag` and `createdAt` fields on the `SDKSessionInfo` type, so a row can show its label and creation time.
5. **Branch it.** Version 0.2.76 added `forkSession()` for branching a conversation from a point.

The functions that act on a single session take its ID first and an optional `opts` argument last:

```
getSessionInfo(sessionId, opts?)
renameSession(sessionId, title, opts?)
tagSession(sessionId, tag, opts?)
forkSession(sessionId, opts?)
```

A browser that offers all five steps needs version 0.2.76 or later. A read-only one that lists sessions without paging and displays their messages can work from 0.2.59.